**How the Claude Code `--environment` flag dispatches a session**

A self-hosted environment runs Claude Code cloud sessions on a runner image that you build and maintain. The feature is in public beta on Team and Enterprise plans. The CLI's `--environment` flag, which needs Claude Code v2.1.224 or later on the machine issuing the command, sends a new session to one of these environments by ID:

```bash
claude -p "<prompt>" --environment <environment-id> --output-format json
```

The command does three things: it creates the session on the named environment, prints the session ID and a link to the session, and exits. Claude's reply is not part of the output, because the command doesn't wait for it.

If the `remote.defaultEnvironmentId` setting is also configured, the flag wins. The session goes to the environment named on the command line.

Several options can't accompany the flag. `--output-format stream-json` is unsupported. Flags that resume, attach to, or preconfigure a session are also excluded, such as `--resume`, `--continue`, `--teleport`, `--session-id` and `--init-only`.

What happens when `--cloud` appears next to `--environment` depends on what `--cloud` carries:

| What `--cloud` carries | Result alongside `--environment` |
| --- | --- |
| A session ID or URL | Rejected |
| A description, in a non-interactive run | Rejected |
| A description, from a terminal | Accepted as the task, in place of a positional prompt |
| Nothing (bare `--cloud`) | Treated as absent |

A person at a terminal therefore has two ways to state the task, while a non-interactive CI job can't use the `--cloud` description and passes the prompt as in the command above.